Phase 3 (Clarifying Questions) of the `/feature-dev` workflow in Anthropic's Feature Development Plugin presents all of its questions in an organized list and waits for the user's answers before proceeding. The plugin's README labels the phase "Critical" and says it "ensures nothing is ambiguous before design begins." Its OAuth example includes numbered items such as "Existing auth: Replace current auth or add alongside?"